`text/plain` is the MIME type to declare when uploading a .txt, .csv, or .md file to the Files API for use with Claude. Once uploaded, the file is referenced by its `file_id` in a `document` content block, with no conversion to PDF required. The Anthropic Python SDK upload for a Markdown file is:

```python
client = anthropic.Anthropic()

with open("/path/to/notes.md", "rb") as f:
    file_upload = client.files.upload(file=("notes.md", f, "text/plain"))
```